**`speed` in a model update**

`speed` (`Speed` in C# and Go) is a setting inside an agent's `model` object in Claude Managed Agents (beta). The value `"fast"` runs the model in fast mode, at premium prices. When you update an agent to a new model and omit it, it becomes `"standard"`, so include it to keep fast mode. In Python, with `new_model_id` holding a model that supports fast mode:

```python
updated_agent = client.beta.agents.update(
    agent.id,
    version=agent.version,
    model={"id": new_model_id, "speed": "fast"},
)
```

If the new model doesn't support the setting, the API returns a 400 error and leaves the agent unchanged.